**No organization field to fill in**

While modeling requests for a hotel group's back-office tool, a developer adds an "organization ID" setting, as she does for most admin integrations. She then can't find anywhere to send it when the tool manages Claude in Slack.

There is nowhere to send it. In the Claude Tag API, which is in beta and available to Claude Enterprise organizations only, no request names an organization. The key settles the matter: every request acts on the organization that the key belongs to.

That puts one requirement on the key. The Enterprise Admin API key must belong to the Claude Enterprise organization as a whole. The hotel group's primary owner creates it in claude.ai at **Organization settings > API**. The developer can delete the extra setting and configure only the key, sent as `x-api-key`.